Getting an agent to give its own account of a session, covering the actions it took and the findings it reached, helps when debugging Claude Managed Agents (beta). A developer puzzled by a session's outcome can ask for that summary in advance. The place to put the request is the agent's system prompt, in the form of logging instructions.